**Q: So I put my `marketplace.json` on a web server and shared the direct link with my team. Claude Code picks up the marketplace fine, but entries like `./plugins/formatter` go nowhere. What did I miss?**

A direct link to `marketplace.json` is a `url` marketplace source, and with that type Claude Code fetches only that one file. The plugin directories beside it never arrive, so relative paths can't resolve.

Give each plugin an object source that says where to fetch it, such as `github` for a GitHub repository or `git-subdir` for one subdirectory of a git repository:

```json
{
  "name": "formatter",
  "source": {
    "source": "git-subdir",
    "url": "https://github.com/your-org/monorepo.git",
    "path": "tools/formatter"
  }
}
```

Relative paths do work when the marketplace comes from a `github`, `git`, `file`, or `directory` marketplace source.